**Three signs that a Helm-deployed tunnel connected**

Judging whether a Claude Enterprise MCP tunnel installed with Helm is connected takes three observations. First, every gateway pod reads `2/2` under `READY`. Second, your route names appear in log lines confirming that Anthropic accepted the tunnel's connect token. Third, nothing in the log says `at capacity`. The confirmation in the second point is the message `relay authenticated`, and you find it in the log of the `tunnel-client` container. If any of the three is missing, treat the connection check as not passed.